**Message from inside the session**

"Message from inside the session" is a term in the rules for async tools in Claude Managed Agents (beta). It covers exactly three things: a subagent's reply, a follow-up from the primary thread, and the notice that a workflow run ended. The other origin of messages is the developer. The agent's wait after a response that only starts scripts ends when a message arrives, and a message of either origin counts.